A news-monitoring startup on Kubernetes wants a proxy to insert API keys into its agents' requests, and needs to know what to build first.

For `cma-egress`, the egress gateway in self-hosted Claude Managed Agents, start from the top of the installed release's archive. Reuse the `REGISTRY`, `TAG`, and `PLATFORM` variables from the Kubernetes deployment:

```bash
docker buildx build --platform "$PLATFORM" -f kubernetes/egress/Dockerfile -t "$REGISTRY/cma-egress:$TAG" --push .
```

Next, use OpenSSL 3.0 or later to create a P-384 certificate authority as `egress-ca.crt` and `egress-ca.key`. Store it, along with a random gateway key in both namespaces:

```bash
kubectl -n cma create secret tls cma-egress-ca --cert=egress-ca.crt --key=egress-ca.key
kubectl -n cma-server create configmap cma-egress-ca --from-file=ca.crt=egress-ca.crt
GATEWAY_KEY=$(openssl rand -hex 32)
printf %s "$GATEWAY_KEY" | kubectl -n cma create secret generic cma-egress-gateway-key --from-file=gateway-key=/dev/stdin
printf %s "$GATEWAY_KEY" | kubectl -n cma-server create secret generic cma-egress-gateway-key --from-file=gateway-key=/dev/stdin
unset GATEWAY_KEY
```

Delete `egress-ca.key` afterward.